Lacking any way to mark answers as pass or fail does not make it pointless to compare Claude API effort settings. The runs still show what each setting costs, and placing each task's outputs next to one another gives a human reviewer the material to assess quality. No pass rate appears in the results, though the matrix is otherwise the usual one. Such a run is a cost-only effort sweep; the effort change itself, being a tradeoff of cost against intelligence, stays an unapplied proposal without an eval.